**`N sessions ended while this machine was offline`**

The Claude Code message `N sessions ended while this machine was offline — the environment was cleaned up on the server and can't be resumed.` reports sessions that finished during a period when the machine had no connection. Their server-side environment has been cleaned up, so resuming them is not possible. Claude Code groups the message with network errors.